A department manager at a publishing house asks the company's Claude administrator a simple question: what does the role assigned to her editors actually let them do? The administrator wants an exact answer and not a guess from the role's name.

The Claude API's beta Organization endpoints read RBAC Roles through three GET calls:

```
GET /v1/organizations/rbac_roles
GET /v1/organizations/rbac_roles/{rbac_role_id}
GET /v1/organizations/rbac_roles/{rbac_role_id}/permissions
```

The first lists the RBAC Roles in the organization. The second retrieves one role by ID. The third, List RBAC Role Permissions, returns the permissions that the role grants, and that is the call that answers the manager's question. The administrator can find the editors' role in the list, then put its ID into the permissions path.